EvenUp, the AI platform for personal injury law firms that runs on Claude models, counts an Oregon firm among the customers described in Anthropic's case study. At that firm, drafting turnaround fell from months to days. The firm's own team reported that revenue had grown 400% in one year.